**Pre-launch checklist: web tools on a self-hosted Claude Managed Agents deployment**

Work through these items before an agent that has `web_search` or `web_fetch` enabled goes live in a `self_hosted` environment, where your own worker runs the file and bash tools.

1. **Confirm that nobody expects the web tools to run on your machines.** Both still execute on Anthropic's servers, and a self-hosted environment does not limit what they reach.

2. **Put the limit on the tool.** Each web tool has an entry in the `configs` array of `agent_toolset_20260401`, and a domain list on that entry is how you control its reach.

3. **Pick one list type per entry.** Use `allowed_domains` when the named hosts should be the only reachable ones. Use `blocked_domains` when the named hosts should never be reached. One entry cannot hold both. The two tools keep separate lists, so search may use an allow-list while fetch uses a block-list.

4. **Handle a rejected list.** An invalid list produces a 400 `invalid_request_error` on agent create or update, and on session create or update when the request supplies `tools`. The message gives the list name and a zero-based index. In `allowed_domains.0: IP addresses are not supported...`, the first entry of the allow-list is at fault.

5. **Check the organization's switches.** The Console's **Capabilities** page (`https://platform.claude.com/settings/capabilities`) lets an admin turn web search or web fetch off, and that choice applies in sessions. The session keeps running, but each call to the disabled tool returns an error result to the agent. A session that is still going therefore does not prove that the tool works.